A new paralegal starts Monday at a law firm, and Rafael, who runs the firm's helpdesk, wants his onboarding script to place her in the litigation team within Claude Enterprise automatically.

The Claude API's beta RBAC Groups endpoints include one that adds a User to an RBAC Group:

```
POST /v1/organizations/rbac_groups/{rbac_group_id}/members
```

Rafael fills in the litigation group's ID for `{rbac_group_id}`. Whether this works depends on how the group was set up. When an identity provider provisioned the group, it has source type `"scim"`, and its membership cannot be modified via the API, so his script cannot add the paralegal there. Groups created through the API have source type `"direct"` and fall outside that restriction.